**Five actions, one ARN: I was told that's all a synchronous Messages caller needs on Claude Platform on AWS. Which five, and what's the catch?**

```json
{
  "Effect": "Allow",
  "Action": [
    "aws-external-anthropic:CreateInference",
    "aws-external-anthropic:CountTokens",
    "aws-external-anthropic:GetModel",
    "aws-external-anthropic:ListModels",
    "aws-external-anthropic:GetWorkspace"
  ],
  "Resource": "arn:aws:aws-external-anthropic:us-west-2:123456789012:workspace/wrkspc_01AbCdEf23GhIj"
}
```

That statement, with your own workspace's ARN in `Resource`, is the minimal grant for synchronous inference on one workspace. The catch is that it assumes AWS SigV4 authentication. A principal that authenticates with an API key needs a separate `Allow` for `aws-external-anthropic:CallWithBearerToken` with `Resource: "*"`, because that action does not bind to a workspace ARN. Enumerating workspaces is also extra: `ListWorkspaces` is account-scoped, so it goes in its own `Allow` statement, again with `Resource: "*"`.